**Decision guide: which `role` value to send to the Claude API's Update User endpoint**

The Update User endpoint, `POST /v1/organizations/users/{user_id}`, exists to set a new organization role for an existing member. Choosing the value for its `role` body parameter starts with one question: what type of organization does the member belong to?

| `role` value | Console and API organizations | Claude Enterprise organizations |
|---|---|---|
| `"user"` | Accepted | Accepted |
| `"developer"` | Accepted | Not accepted |
| `"billing"` | Accepted | Not accepted |
| `"claude_code_user"` | Accepted | Not accepted |
| `"managed"` | Not accepted | Accepted, with an extra scope |

**In a Console or API organization,** pick one of four roles: `user`, `developer`, `billing` or `claude_code_user`. If the goal is to make someone an admin, this endpoint will not do it, since `admin` cannot be assigned through the API.

**In a Claude Enterprise organization,** the choice is between `user` and `managed`. Before sending `managed`, check the caller's scopes, which are the named permissions that authorize a request. Moving a User to `managed` needs `write:rbac_groups` on top of `write:members`, so `write:members` alone is not enough for that change.

**For tooling that serves both types,** `user` is the only value on both lists. Every other value has to be selected according to the organization type, so a single fixed menu of all five roles would offer choices that a given organization does not accept.